To serve version `pluginver_01KaZmQpRsTuVwXyZ2b4c6d8` of an organization-owned Plugin from the command line, a Claude Enterprise administrator puts the Plugin's ID in `$PLUGIN_ID` and an Admin API key with the `write:plugins` scope in `$ANTHROPIC_API_KEY`. Running the command below pins that version, and no undo exists at present in the API or in claude.ai.

```bash
curl https://api.anthropic.com/v1/organizations/plugins/$PLUGIN_ID \
    -H 'Content-Type: application/json' \
    -H 'anthropic-version: 2026-10-21' \
    -H "Authorization: Bearer $ANTHROPIC_API_KEY" \
    -d '{"served_version_id": "pluginver_01KaZmQpRsTuVwXyZ2b4c6d8"}'
```

This curl command calls the Update Plugin endpoint of the Plugins API.